A developer behind a public story-writing site, powered by Claude on Amazon Bedrock's `bedrock-runtime` endpoint, deletes his logs every three days. When he notices that one account may have been abusing the service two weeks earlier, nothing is left to examine.

Anthropic recommends logging activity on at least a 30-day rolling basis, meaning that the most recent 30 days or more are always on hand. There are two reasons for it: to understand your activity, and to investigate any potential misuse. Thirty days is the recommended minimum, so a longer window also meets it.

The records can come from Bedrock's invocation logging service, which logs the prompts and completions associated with his usage. Switching it on gives neither AWS nor Anthropic access to that content.